Latency and cost can drop meaningfully when predictable actions are chained in a single turn, provided the workload lets the model confidently plan several steps ahead. That is the claim Anthropic's computer-use-best-practices quickstart (anthropics/claude-quickstarts) makes for batching. When the model issues one single-action call on its own, the demo appends a `BATCH_REMINDER` to encourage batching. The tools that do the chaining are named `computer_batch` and `browser_batch`.